A catering company's menu drafter saves whatever text is on screen to its database when a reply seems finished. That text was assembled from fragments streamed by Claude Managed Agents, and the developer wonders whether it is safe to keep.

It is not the version to keep. Text gathered from live previews (the `event_delta` events enabled by `event_deltas[]`) is a scratch buffer keyed by `(event_id, index)`. Previews are best effort, and under load the server may shed deltas, leaving only a prefix of the text. When the buffered `agent.message` arrives, the client matches it by `id`, discards the accumulated preview and renders the message's content instead. That buffered event is the authoritative record, so it is the one to save.

The component that writes to the database can ignore previews entirely: a client that does so still receives a complete, correct stream.